**`evaluated_permission` across the three tool event types**

`evaluated_permission` is a field on tool events in a Claude Managed Agents stream that directs the client's next step. For `agent.tool_use` and `agent.mcp_tool_use`, a value of `"ask"` says that the call is paused until the client decides. For `agent.custom_tool_use`, where the client does the executing, the field determines whether the tool gets run.

```python
if event.type in ("agent.tool_use", "agent.mcp_tool_use") and event.evaluated_permission == "ask":
    ...  # paused: send a user.tool_confirmation
elif event.type == "agent.custom_tool_use" and event.evaluated_permission == "allow":
    ...  # run the tool, send the result
```